A solo lawyer in Poznań handles matters that touch both Polish statutes and European Union rules, and she wants Claude to work from legal materials she can trace. She finds Lawtern, a plugin listed in the Claude marketplace. According to its listing, Lawtern provides verified sources of Polish and EU law: legislation, case law, decisions, registers and calculators. These reach Claude through the Lawtern MCP connector, which is included in the plugin. To start, she opens the Lawtern page in the marketplace and selects "Add to Claude".

One condition applies to everything she gets back. The listing states: "Odpowiedzi mają charakter informacyjny i nie stanowią porady prawnej." In English, the answers are informational and do not constitute legal advice. The word "verified" is the listing's own description of the sources.